Typing a request in Claude Desktop without first deciding whether it belongs in chat or in Claude Cowork is what Anthropic calls unified Claude. It brings the two together so that there is one message box and no selection step beforehand. Where the device can run Cowork, what the user types begins a Cowork session, and elsewhere it begins a chat.